# Worked example: a landing page spec for Claude Opus 4.8

A supplement brand called AEFRM wants a cold, metallic desktop landing page. Left to its defaults, Claude Opus 4.8 tends toward its house style: a cream background near `#F4F1EA`, serif headings in Georgia, Fraunces, or Playfair, italic word-accents, and a terracotta or amber highlight. Adding "don't use cream" tends only to swap in a different fixed palette. A concrete specification is one of two reliable overrides (the other is having the model propose options before it builds), since Claude Opus 4.8 follows explicit specs precisely.

The spec opens with the visual direction:

```text
The visual direction should come from a cold monochrome atmosphere using pale silver-gray tones that gradually deepen into blue-gray and near-black, similar to a misted metallic surface.
```

Shape and motion get exact values:

```text
Use 4px corner radius consistently across cards, buttons, inputs, and media frames.

Buttons should be flat and precise, with subtle hover changes using transition: all 160ms ease out where brightness and border contrast shift slightly rather than using dramatic motion.
```

Colors are fixed by hex code:

```text
Color palette should stay within this range:
#E9ECEC, #C9D2D4, #8C9A9E, #44545B, #11171B.
```

Other lines request generous margins, a square and angular sans-serif with wider letter spacing, and a section order of hero, benefit grid, ingredients, and call to action.

The corner radius line also lists each element it covers. That matches a broader trait of Claude Opus 4.8, which reads prompts literally, so an instruction meant to apply widely should state its scope. The same wording pattern appears in "Apply this formatting to every section, not just the first one."